Claude Platform OAuth, the feature set that covers linked billing and the management of linked customers, is a Beta Service. That label means prerelease software, provided under your agreement with Anthropic, such as the Commercial Terms of Service, together with the Service Specific Terms. During the beta, its endpoints, parameters and behavior can change. Anthropic also cautions that Claude Platform OAuth might not be suitable for production use.